A skeptical developer at a recipe-scaling software firm suspects that cheaper helper agents scored lower in Anthropic's coding test only because of strict scoring.

That is partly right. In the Claude Managed Agents benchmark of October 21 to 23, 2026, an attempt failed if a safety check stopped it, the platform's safeguard refused a turn, or the evaluation voided it, unable to confirm that its safety checks saw every step. Voids hit only configurations with Claude Haiku 5.5 subagents: 72 of 2,010 with the delegation prompt, 57 in one run.

That configuration trailed Claude Opus 5.5 alone at `medium` effort by 4.2 points. Redoing its part of the run gave 3.6 (1.0 to 6.3). Excluding stopped and voided attempts on both sides gave 1.7 (4.4 fewer to 1.1 more). The rules explain part of the loss, not all, so the firm should measure its own pass rate.